# Interview question: leftover tool calls in a Claude agent

**The question.** A TypeScript agent uses strict tools (tools marked `strict: true`, whose input must fit a schema) on a model later than Claude 5.5. Claude attempts four calls in one turn, the third doesn't match its schema, and the response ends with `stop_reason: "schema_enforcement_failed"`. What is in the response, and what should the agent do?

**A strong answer covers four points.**

*Contents.* The third call is left out, and so is the fourth, because everything after the mismatched call goes with it. The first two can stay. If the turn was streamed, the third call's block can remain open, and the final message from a TypeScript or Python stream helper can end with a `tool_use` block whose `input` is incomplete.

*Action.* The surviving calls are not to be executed. This stop reason flags the rare response that missed its schema, and the whole response is thrown away: no tool runs, and nothing is appended to the history.

*Helpers.* With some exceptions, the SDK's tool runner already declines to run the calls that stay. A runner given an output format can raise the same error as `client.messages.parse()`, which is `AnthropicError` in TypeScript and `pydantic.ValidationError` in Python. A stream helper with an output format raises that error when the JSON is cut short.

*Message threads.* If the conversation lives in a message thread, the failed response can remain there. The agent resends in a new create request and starts a fresh thread that omits it. A thread's stream that has already delivered part of a strict tool call ends with an `error` event.

**A weak answer** runs the first two calls because they look complete, or continues in the old thread.